**Checking that an Agent Skill is well formed**

*Is there a linter or something? I keep second-guessing my frontmatter.*

There is a validator in `skills-ref`, the Agent Skills reference library, which lives in the `agentskills/agentskills` GitHub repository. Point it at your skill's directory:

```bash
skills-ref validate ./my-skill
```

The command checks that the frontmatter of `SKILL.md` (the YAML block at the top of the file, with fields such as `name` and `description`) is valid and follows all naming conventions. Those conventions require a `name` of 1-64 characters that uses only lowercase letters, numbers and hyphens, has no leading, trailing or consecutive hyphens, and matches the parent directory name. Replace `./my-skill` with the path to your own skill.